The `delete` method on `client.organization.invites` in the Anthropic Python SDK withdraws a Claude Enterprise invite through the Admin API. For a `pending` invite, it deactivates the link in the invitation email. For an `expired` invite it returns 400, and for an `accepted` invite it returns 400 as well; in that case, remove the member instead. The Enterprise Admin API key needs `write:members`.

```python
client = anthropic.Anthropic()

deleted_invite = client.organization.invites.delete("invite_01QrStUvWxYzAbCdEfGhIj")

print(f"id: {deleted_invite.id}")
```